SAP S/4HANA is rated Tier 3 in the known-systems registry of the Claude for Manufacturing plugin's `custom-connector` skill. Access runs through OData services or BTP, there is no official MCP server for business data, and API access may need a license tier. The older on-prem SAP ECC is rated Tier 3 or 4, reached by RFC/BAPI or a read-only database view, with the warning: "Expect a project, not an afternoon."